`speed: "fast"` is the Claude API setting that enables fast mode on Claude Fable 5.2 or Claude Opus 5.5. Fast mode delivers up to 2.5x higher output tokens per second and is billed at twice the standard token prices. One caution applies to multi-turn use: switching speed partway through a conversation misses the prompt cache.